The operations team at a translation agency wants an internal admin page showing the bulk jobs they have sent to Claude and where each stands. Their Ruby developer currently copies job identifiers into a spreadsheet by hand.

These jobs are Message Batches, groups of Claude API requests submitted together, and the Ruby SDK can enumerate them. `client.messages.batches.list` lists batches, and chaining `auto_paging_each` iterates over them while handling the paging:

```ruby
client.messages.batches.list.auto_paging_each do |batch|
  puts "#{batch.id}: #{batch.processing_status}"
end
```

Statuses are Symbols in the Ruby SDK, so a filter for finished jobs compares `processing_status` with `:ended`; the string `"ended"` never matches. With an ID from the list, the admin page can read output through `client.messages.batches.results_streaming(batch.id)` or stop a job with `client.messages.batches.cancel(batch.id)`.